Before trusting that one arm of a Claude eval was cheaper or scored higher, a developer needs proof of what ran and how it was counted. That proof consists of the model id taken from each response instead of the configured value, per-case usage fields from an eval surface that reports them, and scoring in which auto-retry that passes on either attempt has been turned off. An arm missing this proof is set aside as non-evidence. The collected checks are called wiring receipts.